**What are all the ways to install `ant`, the Claude API command-line tool, and which works on which OS?**

There are three routes. The install script covers macOS, Linux and Windows Subsystem for Linux (WSL), Homebrew is for macOS, and `go install` builds from source with Go 1.26.11 or later:

```bash
# macOS, Linux, WSL
curl -fsSL https://platform.claude.com/install/ant.sh | sh

# macOS
brew install anthropics/tap/ant

# from source
go install github.com/anthropics/anthropic-cli/v2/cmd/ant@latest
```

On Windows you can run the curl script inside WSL. One catch applies there: if you sign in with the CLI inside WSL, run your code inside WSL too, because that is how it finds your sign-in.